**Q: In a Claude project, do I need to open a separate session for each task and write it up formally, like I do now?**

You don't. In Claude Projects (public beta on Pro, Max, Ultra, Team, and Enterprise plans), you give Claude work through the project conversation, the single ongoing conversation at the center of the project. Send tasks one at a time or several at once, and add updates and loose thoughts as they come up.

Claude routes each message, and threads do the work and report back. A thread is what Claude starts for a task; threads run in parallel, and each is a cloud session unless you let Claude run it on your computer.